**Q: I'm new to agents, and mine forgets everything between sessions and gets lost on long tasks. Am I right that the Claude on Vertex AI agent workshop addresses that kind of problem?**

You're right. "Building with Advanced Agent Capabilities for Claude on Vertex AI," an on-demand workshop among Anthropic's webinars on claude.com, lists three things it teaches. One is how to maintain context across sessions and learn from past interactions, which matches your forgetting problem. Another is how to help agents break down complex tasks, plan sequences of actions and self-correct, which relates to long tasks. The workshop also teaches how to combine memory, reasoning and custom tools into agent architectures.